**Q: Eval runs on our Claude app are slow. Is there a way to estimate whether a fix is worth a round before running it?**

Yes, you can compute a ceiling. A fix can gain at most what the cases showing the targeted behavior currently lose on the metric. Count those cases in the train split (the cases whose transcripts are read while iterating) and add up what the behavior costs across them.

As an illustration, if 3 of 100 equally weighted pass/fail cases fail from the behavior, a perfect fix gains at most 3 points on those 100. Compare that bound with the eval's noise floor, the score movement caused by chance between runs. When even a full fix would land inside the floor, the eval cannot reliably detect it.